The Claude Agent SDK stores every conversation it runs as a JSONL transcript on disk, under `~/.claude/projects/`. Alongside the agent loop, the SDK ships a set of session management functions that read those transcripts back and organize them. In the Python package `claude-agent-sdk`, these functions are available from v0.1.51. They spare a developer from parsing transcript files or walking the projects directory by hand when adding a conversation history sidebar to an agent product.